Bidders in an online auction need lot descriptions answered before the timer runs out, so the auction house is willing to pay extra for quicker replies. Its finance lead wants figures for an event with 2 million input tokens and 250,000 output tokens.

The relevant option is fast mode, requested with `speed: "fast"` in Messages API requests. These are the Claude API prices per million tokens:

| Model | Input | Output | Event total |
|---|---|---|---|
| Claude Opus 5.5 | $8 USD | $40 USD | $26 |
| Claude Fable 5.2 | $16 USD | $80 USD | $52 |
| Claude Mythos 5.2 | $16 USD | $80 USD | $52 |

Claude Mythos 5.2 is limited to organizations verified through Anthropic's verification programs. These prices are for the Claude API. On Claude Models on Google Cloud (Google managed), Google Cloud sets its own prices.